**Worked example: a counter-notice resting on an uncertain fair-use argument**

Suppose a company's video is removed by its host after a DMCA §512 takedown notice. In-house counsel thinks the use may be fair and runs the takedown skill from the ip-legal plugin in Anthropic's claude-for-legal repository:

```
/ip-legal:takedown --counter
```

This mode drafts a §512(g)(3) counter-notice, which asks the service provider to put the content back up.

Fair use is uncertain here, so the practice profile's `## Decision posture on subjective legal calls` section applies. The practice profile is the plugin's record of how this legal team works. The skill tells Claude not to resolve the question silently but to lay out the factors and flag it for attorney review. Doubt over who holds the rights, whether the work is really the company's, or whether fair use defeats the received claim would get the same treatment.

Counsel reviews the factors and decides to continue. After drafting, Claude runs the skill's "loud gate," a warning and confirmation step that comes before any final output is written. The skill does not bypass it: the gate runs every time in both `--send` and `--counter` modes.

Claude shows the draft in chat as plain text for review before committing it. The content, meant for the provider's counter-notice intake, is written to `<matter-folder>/takedown/<slug>/counter-notice-v<N>.md`.

After the counter-notice is submitted, Claude writes `<matter-folder>/takedown/<slug>/counter-submission.md`, containing:

- the service provider, submission date and confirmation ID
- the end date of the 10–14 business-day watch window, calendared
- a watch for a suit filed in the claimant's district
- a plan for restoration of the content and a separate plan for a lawsuit